**Configuring spend tracking in the Claude apps gateway**

An organization with contracted rates can have the Claude apps gateway apply them, plus a multiplier, to both the spend meter and the cost figures shown to developers; those values go under `pricing` in `gateway.yaml`. The choice between fail-open and fail-closed behavior for spend limits is made under `enforcement`. Authentication for the Admin API and retention for spend limits are set under `admin`. None of these is required, and defaults apply to whichever is missing.